Retrieving docket details and filing information is one of the uses that the Claude marketplace lists for the Bloomberg Law plugin. Going by their names, the tools for that work cover entries (`BLAW__docket_get_entries`), a filing (`BLAW__docket_get_filing`), metadata (`BLAW__docket_get_metadata`) and downloading an entry (`BLAW__docket_download_entry`). They are four of the plugin's 17 tools for working with court dockets from Claude.